A changelog-writing bot has gone quiet for one software company, and the bot's developer finds a run of refused Claude API requests. It turns out that the company disconnected the app last week. The developer searches the inbox and logs for an alert from Anthropic and finds none.

That silence is expected. The bot uses Linked billing, a beta feature of Claude Platform OAuth through which customers pay for a product's Claude usage from their own Claude organization. A customer can unlink the app, and Anthropic doesn't tell the developer when that happens.

The developer is responsible for checking whether customers are still linked, rather than treating an earlier approval as permanent. Without such a check, the first sign may be a refusal: after a connection ends, the Claude API rejects requests billed to that customer and never bills the developer in their place.